The `session.status_idle` to `session.status_running` transition is the point at which Claude Managed Agents (beta) retries a failed connection to a Model Context Protocol (MCP) server. After a connection or authentication error, the retry happens the next time this transition occurs. The developer decides how to respond to the error: block further interaction, trigger a credential rotation, or let the session continue without the affected server's tools.